**How long a turn lasts with async tools**

A turn lasts until no script is open, unless a stop ends it first. That is the rule in Claude Managed Agents sessions with async tools (beta), and it means that a turn can span several messages. Each message that the agent reads before the turn ends continues that turn. The limits on a turn therefore keep counting across those messages.